`DELETE /v1/sessions/{session_id}/resources/{resource_id}` removes a file from a running Claude Managed Agents session (beta). The `resource_id` is the resource's `id`, returned when the file was added or when the session's resources were listed. The CLI equivalent is `ant beta:sessions:resources delete`. In Python, the resource ID comes first and the session ID is a keyword argument:

```python
client.beta.sessions.resources.delete(resource.id, session_id=session.id)
```